# Troubleshooting: Claude Enterprise analytics look different after the move to unified Claude

Unified Claude combines chat and Claude Cowork, so members no longer pick one before they start. These entries are for Owners and Primary Owners of Claude Enterprise organizations on usage-based billing.

**Symptom: an unfamiliar line has appeared in usage reporting.**
This is expected. For a member who has unified Claude, most chat and Cowork usage is reported under "Chat and Cowork unified". Nothing changes in how that usage is counted or billed. Include the new line when you set spend from before the move against spend from after it.

**Symptom: activity from moved members seems to be missing from Top connectors or Top skills.**
Those two cards don't include the "Chat and Cowork unified" line yet, so usage reported on that line is absent from them.

**Symptom: spend changed and you can't tell whether the work changed too.**
Follow one fixed set of members through three views:

1. Pull their spend by day, before and after the move, from the usage and cost data in the Analytics API. This data is in beta, and only the Primary Owner can turn on the API and create the key.
2. Use the API's activity data to see how much of their unified Claude activity is chat and how much is sessions, which are cloud sessions and the Cowork desktop app.
3. Open the Analytics dashboard's Overview page and read "How agentic is their work?" (beta). The chart shows how agentic the work is across your organization and across products. Agentic work is where Claude runs code or works with files and returns finished work to review.

You end up with the change in spend beside the change in how those members work.